A small studio's IT administrator runs Anthropic's example agent server on one office machine, and colleagues used to reach it from their own computers. Since he installed the newer version, those connections no longer get through.

The default address changed. In the claude-quickstarts version of the Managed Agents MCP server, the HTTP server binds `127.0.0.1` by default, whereas the old `cma-mcp` version from anthropics/claude-cookbooks listened on every interface.

To serve it from another address, he needs two settings. `HOST` sets the address, and `ALLOWED_HOSTS` lists the public hostname:

```
HOST=<address to serve from>
ALLOWED_HOSTS=<public hostname>
```

Requests with any other `Host` header are refused, so his colleagues must use the hostname listed in `ALLOWED_HOSTS`. Both steps are part of moving the server off its `127.0.0.1` default.